An on-call engineer named Priya gets paged at night because her company's internal tool can no longer fetch its list of public Model Context Protocol (MCP) servers. Her configuration file holds a hostname that a former colleague added, and she wants to confirm both the correct address and who looks after it. The official MCP Registry, the open catalog of publicly available MCP servers, is hosted at `registry.modelcontextprotocol.io`. Responsibility for that hosted service sits with the MCP Registry Working Group, whose scope covers its operation, reliability, and evolution. Uptime, monitoring, and incident response are explicitly part of that job. If Priya's hostname matches and the trouble is on the service's side, the Registry Working Group is the party in charge of responding to the incident.